Underwriting by AIG Assist, the underwriting tool that the insurer AIG created with Anthropic, had been expanded to eight lines of business, according to Anthropic's case study on the company. The case study counts eight AIG business lines using Claude as of March 31, 2026. The rollout was not finished at that point: AIG was continuing to scale the tool across the company.